The Python libraries in the Claude Cookbook RAG guide (July 2, 2024) each have a stated job in its Retrieval Augmented Generation system. The `anthropic` library is for interacting with Claude, and `voyageai` generates high-quality embeddings. Data manipulation and visualization are covered by `pandas`, `numpy`, `matplotlib` and `scikit-learn`. The notebook installs the first two with these lines:

```python
%pip install anthropic
%pip install voyageai
```